# Case study: an MCP tunnel behind a forward proxy, on an older Argo CD

Hana's company has the Claude Enterprise plan, a forward proxy on its network, and an Argo CD release older than 3.1. One tunnel has a Kubernetes install and two Docker Compose hosts, and it was set up with a setup token (tunnel certificate API, beta).

**Reviewing the images.** In the directory that holds `values.yaml`, Hana renders the chart at the version and digest that she verified:

```bash
helm template mcp-tunnel \
  oci://us-docker.pkg.dev/anthropic-public-registry/charts/tunnel:<chart-version>@<chart-digest> \
  -n mcp-tunnel \
  -f values.yaml > rendered.yaml
```

Each `image` in `rendered.yaml` matches a verified digest except one. Her team built that image on a verified one for the forward proxy, so the digest is their own, as expected.

**Pinning the chart.** Her Argo CD release needs a source with a `chart` field, and that field accepts only a version. Because she can't supply the digest, she copies the verified chart into a company-controlled registry with immutable tags and sets the exact version.

**Checking the certificate authorities (CAs).** An Owner revokes the setup token, which leaves in place any CA that the token added. Hana therefore prints a CA fingerprint for each install. For an install on Helm, the rule is to use its own name and cluster context, and for one on Docker Compose, its own deployment directory. Her second Compose host was added from the first and uses the first host's CA. She also includes a stopped install that shares the cluster, since stopped installs and those that share a cluster or host are part of the check.

The Owner compares the fingerprints with **Certificates** on the tunnel's page. The forward proxy's CA isn't among them, and it isn't expected to be.